# Managed settings in Claude Code

Managed settings are the settings that an organization deploys to every developer's machine. Claude Code ranks them above every other settings level, so a value from a user file, a project file, a local file or `--settings` does not override them. The exception is a small group of security-sensitive cases in which a stricter value from a lower level still counts.

Four mechanisms can deliver managed settings to a machine:

1. Server-managed settings
2. MDM (mobile device management) or OS-level policy
3. A `managed-settings.json` file
4. The Windows `HKCU` registry

MDM delivery and file delivery share the name endpoint-managed settings, because in both cases the policy is stored on the developer's device. Server-managed settings differ in that Claude Code fetches them.

All four mechanisms carry the same policy keys as a `settings.json` file, which means the settings reference applies to each of them. A few keys are tied to particular sources, and the Scope line of a key's reference entry says which. They fall into three groups:

* **Delivery controls**: `policyHelper`, `wslInheritsWindowsSettings` and `managedSourcesBehavior`
* **Gateway login keys**: `forceLoginGatewayUrl`, `gatewayInternalNetworks`, `inferenceIdpOidc` and the `"gateway"` value of `forceLoginMethod`
* **Sign-in keys**: `enforceAnthropicSignIn` and `allowedAdminConsoleOrgUUIDs`

A single machine can receive policy through more than one mechanism. By default, Claude Code uses one of those policies and ignores the others. An administrator who wants every source to apply has to turn on an opt-in for that behavior.